**Stops with open scripts in Managed Agents async tools**

A stop of the agent's turn, such as a refusal or the tool use limit, usually doesn't end the agent's scripts. In a Claude Managed Agents session (beta) with async tools, scripts stay open after most stops and continue with no time limit. The thread stays `running` while they work, so runtime accrues. Interrupt the agent to end them. At the budget, the server ends some scripts itself.